**Limiting Managed Agents deployment runs to a time window**

When only runs from a certain period matter, the Claude API's beta List Deployment Runs endpoint accepts date-time bounds. A lower bound that includes the exact instant is `created_at[gte]`, and one that excludes it is `created_at[gt]`. For the upper end, `created_at[lte]` includes the instant while `created_at[lt]` leaves it out. All four are optional. This request covers May 2026, including its first instant and excluding the start of June:

```bash
curl -g "https://api.anthropic.com/v1/deployment_runs?created_at[gte]=2026-05-01T00:00:00Z&created_at[lt]=2026-06-01T00:00:00Z" \
    -H 'anthropic-version: 2026-10-21' \
    -H 'anthropic-beta: managed-agents-2026-04-01' \
    -H "Authorization: Bearer $ANTHROPIC_API_KEY"
```